Filing budget posture is one of the settings that the invention-intake skill reads from a company's practice profile in the ip-legal plugin of Anthropic's claude-for-legal repository. The skill names three postures. Aggressive means filing everything that passes the screen. Selective means filing the best few. Minimal means filing only what the business needs to protect. According to the skill, the posture shapes the recommendation in the output that Claude produces after screening an invention disclosure.